**`claude_desktop_config.json` locations**

`claude_desktop_config.json` is the file in which Claude for Desktop is configured for the Model Context Protocol (MCP) servers you want to use. Its path depends on the operating system:

- macOS: `~/Library/Application Support/Claude/claude_desktop_config.json`
- Linux: `~/.config/Claude/claude_desktop_config.json`
- Windows: `$env:AppData\Claude\claude_desktop_config.json`

The file may not be present yet. In that case you have to create it yourself at that path and edit it in a text editor.